# Questions and answers: what BetaToolRunner.addTools() accepts

`addTools()` is a method of `BetaToolRunner`, the beta tool loop in the Anthropic TypeScript SDK. It works with the `inline-tools-2026-09-15` beta, passed in `betas`.

**What can be passed?** The same two kinds of item that `tools` holds: runnable tools, which carry a `run` function, and raw tool definitions. Either way the model is sent the entire definition.

**When can the model use a newly added runnable tool?** Starting with the request that contains its definition. If the runner already has a runnable tool by that name, the newcomer takes over at once, including for a call that the model made in the message currently being handled.

**How is a server tool added?** Pass its raw definition, since the API runs it.

```ts
runner.addTools({ type: 'web_search_20250305', name: 'web_search' });
```

**What happens with a raw client tool?** Raw definitions go out unmodified and the runner never executes them; it also stops executing any tool that has the same name. A call to a raw client tool produces a "not found" error result, identical to the outcome when such a definition is listed in `tools`.

**Is an `mcp_toolset` definition enough on its own?** No. Its server must also be present in `mcp_servers`, and `addTools()` does not modify that parameter.

**Can a browser or computer toolset be added?** Runnable toolsets cannot be added with `addTools()` or taken away with `removeTools()`, and `addTools()` also excludes a raw definition of a toolset the runner already has. To change a runnable toolset, create a new runner, or call `setMessagesParams()` on a run that uses `thread: false`.